**If I give our reporting script Claude Viewer, could a bug in it change anything or send messages? This is for Claude Models on Google Cloud (Anthropic managed).**

No. Claude Viewer, whose role ID is `roles/claude.viewer`, is read-only. In Claude Models on Google Cloud (Anthropic managed), it grants every `get` and `list` permission on workspace resources, so the script can fetch a resource or list resources. Creating or changing workspace resources, which includes sending messages, starts at the next role, `roles/claude.user`. Grant `roles/claude.viewer` on the Google Cloud project to the identity that runs the script.